**Q: I use Claude Haiku 4.5 for quick questions. Would it know about something that happened in autumn 2025?**

It may not. Claude Haiku 4.5 was trained on data up until July 2025, and autumn 2025 comes after that. July 2025 is the model's knowledge cutoff, the date up to which its training data extends. For events beyond the cutoff, Claude Haiku 4.5 may have no awareness of them or may give information that isn't accurate. Claude Haiku 5.5 has a later cutoff, since it was trained on data up until June 2026, a period that includes autumn 2025.